**Q: I switched Claude Code to plan mode. What will it give me, and is it take-it-or-leave-it? I thought I'd have to start over if one step was wrong.**

You don't have to start over, because the plan can be amended. In plan mode (press Shift+Tab until the mode indicator shows "plan"), Claude Code analyzes the code and produces a numbered plan. It lists every file that will be modified and the change to be made in each one. You can approve the plan as it stands or adjust it. During an auth refactor, for example, you might reply:

```
> don't touch the logout route
```

Claude Code edits no files until you give your approval.